Ingrid builds internal tools for a games studio. Her next admin screen has to add a certificate to a tunnel, show the existing ones, open a single one, and retire an old one.

Four endpoints in the Claude Tunnels API cover this, all nested under the tunnel's path:

```http
POST /v1/tunnels/{tunnel_id}/certificates
GET  /v1/tunnels/{tunnel_id}/certificates
GET  /v1/tunnels/{tunnel_id}/certificates/{certificate_id}
POST /v1/tunnels/{tunnel_id}/certificates/{certificate_id}/archive
```

In order, these are Create Tunnel Certificate, List Tunnel Certificates, Get Tunnel Certificate and Archive Tunnel Certificate. Creating and listing share one path and differ by method. Getting and archiving also need the certificate's ID as `{certificate_id}`.

Every one of the four requires this header:

```http
anthropic-beta: mcp-tunnels-2026-06-22
```

Because the Tunnels API is in research preview and may change without a deprecation period, Ingrid keeps the four calls together in a single file.